**Matching the mail host to the certificate in self-hosted Managed Agents**

The name that a self-hosted Claude Managed Agents server uses to reach its mail server has to be one of the names listed on that mail server's certificate. To correct a mismatch, look at the names on the certificate, put one of them in the `mail.host` setting, and restart. A mismatch of this kind shows up in the server log as `the certificate is not valid for the configured host`.